Kwame writes the backend for a meal-planning connector whose weekly plan appears as an interactive panel in Claude. The frontend developer asks him for some reliable way to tell which of several panels came from the latest request. Kwame wonders where to put such a marker and what it should contain.

The MCP App supersession pattern defines both. The server stamps each tool result with an election key, a `{createdAt, seq}` pair. `createdAt` holds server wall-clock time, and `seq` is a monotonic counter. The pair goes in `structuredContent`, the typed JSON payload slot of an MCP tool result. A TypeScript tool handler for a cart returns it next to its other data:

```ts
return {
  content: [{ type: "text", text: `Cart rendered with ${list.length} item(s).` }],
  structuredContent: { items: list, seq, createdAt },
};
```

Widget copies then compare these keys over a `BroadcastChannel` to elect the newest instance.